A freelance web designer keeps a written inventory of every add-on he uses, noting the parts each one contains and any outside address it talks to. He is filling in a row for a tool that suggests matching colors.

The marketplace listing for Color Palette Generator, Pagespool's plugin for Claude, names two components under "What's included". The first is "Pagespool for pastel", which connects to `api.pagespool.com`. The second is named `color-palette-generator`, and its description says to use it when someone asks which colors go together or what color something should be. His inventory row therefore has two entries, with `api.pagespool.com` recorded against "Pagespool for pastel", the component for which the listing gives that connection.